**Q: We were told our Claude for Manufacturing connector is "tier 4." If our software vendor pushes an upgrade and something changes underneath, how would the trouble show up?**

As bad or missing data, with no error raised. The custom-connector skill in Anthropic's Claude for Manufacturing plugin has a table listing how connectors fail by numbered tier, and the entry for tier 4 is schema drift. That term describes a vendor upgrade changing the underlying table with no error, after which the view returns the wrong thing or nothing. Claude is told to state this failure mode before handing over a tier 4 connector and to name who fixes it.